Good work often follows rules that its author would never think to put in writing. Showing Claude the work itself, such as a paragraph you rewrote well, lets it work out those rules. Claude can then be asked to save them as written instructions that it opens when a matching job arrives, which is what a skill is.